# Ask an Engineer: "Must My Router Strip `block_binding` When It Changes Models?"

**The question.** "Our Claude API gateway moves a conversation between Claude Fable 5.2 and Claude Sonnet 5.5, and sometimes to a model without preserved thinking. We set `thinking.block_binding` to enforce the check that replayed thinking blocks still match their conversation. Some hops return 400. Should the router remove the object on each switch?"

**The answer.** The object can stay, under two conditions. Every request must carry the beta header `anthropic-beta: thinking-binding-controls-2026-08-01`, and every model on the route must accept `block_binding` with the `thinking` type that you send it. Go through the failing hops with those conditions in mind.

First read the error text. An ending of `block_binding: Extra inputs are not permitted` is what the API returns today when the header is absent, perhaps because one code path forgot it. Do not take it as a sign that the preserved-thinking check ran.

Then look at the thinking type on each hop:

| Type sent | Outcome |
|---|---|
| `adaptive` | The type to use on a model that runs the check |
| `enabled` | 400 on Claude Fable 5.2 |
| `"between_tools"` | Claude Sonnet 5.5 rejects `block_binding` |
| `"disabled"` | 400 with `block_binding` on every model |

For your two named models, this configuration fits both:

```json
"thinking": {"type": "adaptive", "block_binding": {"prefix_mismatch_behavior": "drop_block"}}
```

On the model without preserved thinking, `block_binding` under the header has no effect. The response there still reports drops from the model check, which decides whether the current model can read a given block.